`CMA_STORE__CREDENTIALS_ENCRYPTION_KEYS_RETIRING` carries the setting `store.credentials_encryption_keys_retiring` for a self-hosted Claude Managed Agents server on `store.backend: postgres`. It contains earlier encryption keys, and the server can still decrypt with them during a key rotation. It has no default. It needs `store.credentials_encryption_key`, the key that encrypts stored credentials in the database. The setting is environment only, which means the server doesn't start if it is placed in the settings file.